**The model marked deprecated on 2026-06-05 in Anthropic's Foundry SDK**

When a developer upgrades the Anthropic TypeScript Foundry SDK from 0.2.0 to 0.3.0, one of the changes picked up is a deprecation mark on a model. The model concerned is Claude Opus 4.1. Release 0.3.0, dated 2026-06-05, made this change under its API features, with the entry "mark Claude Opus 4.1 as deprecated".